**Timeline of the Year-End 1099 Scenario in tax-season-organizer**

The file `year-end-1099.md` is a reference example for the tax-season-organizer skill in Anthropic's Small Business plugin, found in the anthropics/knowledge-work-plugins repository on GitHub. Its people and amounts are sample data. The dates below are the ones that the scenario uses.

**January 1 to December 31, 2024.** A fictional digital marketing agency pays its contractors and vendors. This is the tax year under review.

**The request.** Marcus, the agency's owner, asks Claude to pull together a list of who needs a 1099.

**The preparation.** Work proceeds in four steps: pulling contractor payments from all payment systems, aggregating and deduplicating them by payee, applying the USD 600 threshold together with a W-9 check, and delivering the prep list.

**January 10, 2025.** The 1099 prep list bears this date. It is marked for the accountant's review and as not being tax advice.

**Before January 31, 2025.** Missing W-9 forms have to be collected, since the business cannot file without them. A vendor with an EIN recorded in QuickBooks is counted as having a W-9 on file. Two contractors lack one and appear on the "Missing W-9 action list": Bob Nguyen and Northwind Design. The second was paid only through PayPal, and its full legal name must be obtained first. The list points to the IRS form at https://www.irs.gov/pub/irs-pdf/fw9.pdf. The accountant's checklist also asks for confirmation of two corporation exemptions and of how to handle overlap with the 1099-K that the example says PayPal issues.

**January 31, 2025.** The checklist gives this deadline for filing the 1099-NECs and for filing the 1096 transmittal with the IRS.